During review of a Java invoicing assistant, a colleague asks what Claude actually receives for the `CalculateSum` class, since nobody wrote a name or a schema for it.

The beta tool runner in the Claude Java SDK derives both from the input class given to `BetaRunnableTool.of(...)`. The tool name is the class name in snake case, so `CalculateSum` becomes `calculate_sum`. The JSON schema is generated from the annotated fields. For `double a` and `double b`, the result is:

```json
{
  "name": "calculate_sum",
  "description": "Add two numbers together",
  "input_schema": {
    "type": "object",
    "properties": {
      "a": { "description": "First number", "type": "number" },
      "b": { "description": "Second number", "type": "number" }
    },
    "required": ["a", "b"],
    "additionalProperties": false
  },
  "strict": true
}
```

Both fields have type `number` and both are required. `"additionalProperties"` is `false`, and the SDK marks the tool `"strict": true`, which is the setting for strict tool use.